The page "Model IDs and versioning" is Claude Platform's reference for how model IDs, aliases and pinned snapshots work. It lives at https://platform.claude.com/docs/en/about-claude/models/model-ids-and-versions. A model ID is the string that identifies a Claude model on a platform. Claude Mythos 5, for example, is `claude-mythos-5` on the Claude API and Microsoft Foundry, and `anthropic.claude-mythos-5` on Amazon Bedrock. Developers consult this page when they need the workings of IDs in general, along with aliases and pinned snapshots, rather than one model's string.